**Opus 5.6, Sonnet 5.6, Opus 5.5, Opus 5, Fable 5 and Mythos 5 as executors**

For an executor (top-level `model`) of `claude-opus-5-6`, `claude-sonnet-5-6`, `claude-opus-5-5`, `claude-opus-5`, `claude-fable-5` or `claude-mythos-5`, the Claude API's beta advisor tool permits these advisors in the tool definition: `claude-mythos-5-2`, `claude-fable-5-2`, `claude-mythos-5-1`, `claude-fable-5-1`, `claude-mythos-5`, `claude-fable-5`, `claude-opus-5-6`, `claude-opus-5-5` and `claude-opus-5`. One executor in the group has a tenth option: `claude-sonnet-5-6` also accepts `claude-sonnet-5-6` as its advisor. Other pairs return `400 invalid_request_error`.